Daniel's stock-check tool for a bicycle shop returns a bare list of part numbers. A newer client handles it, but a colleague's older client rejects the response.

The cause is `structuredContent`, the field that holds a Model Context Protocol (MCP) tool's structured result. It used to be typed `{ [key: string]: unknown }`, which meant objects only. In the TypeScript SDK reference implementation of MCP proposal SEP-2106 (created 2026-01-06), it can be any JSON value: an object, an array or a primitive. Clients written against the previous format may reject anything that is not an object.

SEP-2106 prescribes the fix. A server that puts an array or primitive in `structuredContent` must also emit a `TextContent` block containing the same JSON, serialized. Once Daniel adds that block, clients that do not understand non-object results can fall back to the text.